The ephemeral cache marker enables prompt caching on a tool result under the beta tool runner, the helper in Claude's SDKs that runs tools automatically. Its spelling depends on the language.

Go:

```go
CacheControl: anthropic.NewBetaCacheControlEphemeralParam(),
```

Java:

```java
.cacheControl(BetaCacheControlEphemeral.builder().build())
```

PHP:

```php
'cache_control' => ['type' => 'ephemeral'],
```

Ruby:

```ruby
block[:cache_control] = {type: "ephemeral"}
```

Placement differs as well. Go and Java set the marker on the inner text block that the tool returns, since their runners cannot currently set it on the outer `tool_result` block. PHP and Ruby write it on the `tool_result` block itself.